Reusing the key that already encrypts your bucket may look like a shortcut when a Claude Platform workspace with customer-owned storage needs a key attached. Don't do it, because the two roles call for separate keys. The key produced while you create the bucket and roles is the bucket's key, and it encrypts the bucket. The key that goes on the workspace and encrypts your data comes from your key management service, and its name is the customer-managed key (CMEK).